`search_tools(query, top_k=5)` is the Python search function in the Claude Cookbook recipe "Tool search with embeddings", published November 24, 2025. Its first step turns the natural-language query into an embedding, a vector that captures meaning. It uses `embedding_model`, the SentenceTransformer `all-MiniLM-L6-v2` model that already encoded the tool definitions, so query and tools land in a single vector space where they can be compared.

```python
query_embedding = embedding_model.encode(query, convert_to_numpy=True)
```